An engineering manager's team works mostly in Claude Code, and he wonders whether the collaboration statistics in Anthropic's AI Fluency Index (February 2026) describe his developers too.

The published percentages come from Claude.ai conversations. In preparation for the study, Anthropic conducted some initial analysis that found consistency between Claude Code conversations and those in Claude.ai, but the report called this result preliminary. Claude Code is mostly used by software developers, and its very different user base and functionality imply that more substantial research is necessary. Anthropic said it would like to explore AI fluency behaviors, the habits of effective human-AI collaboration that the index tracks, in Claude Code.

When the manager shares the figures with his team, he should label them as Claude.ai findings and describe the match with Claude Code as an early indication.